# How to Write Numbers and Dates in a Business Pulse

The business-pulse skill in Anthropic's Small Business plugin has an output template that tells Claude how to present figures in a Business Pulse report. These steps apply its formatting rules.

**Step 1: Find the currency code.** Take the business's ISO currency code, such as `AUD`, `GBP` or `USD`, from the `## Business context` block. The code goes before the figure, and a bare symbol such as `$` is never used.

**Step 2: Shorten large amounts.** Write thousands as `AUD 43k` and millions as `GBP 1.2m`, and leave out unnecessary decimals.

**Step 3: Pick the arrow.** Use ▲ for up, ▼ for down and ▬ for flat. A change counts as flat when it is below 1%.

**Step 4: Add the delta.** The size of the change always follows the arrow, separated by a space: `▲ USD 2k`, not `▲USD 2k`.

**Step 5: Round percentages.** Trends take one decimal, as in "▲ 8.3%". Other percentages are integers.

**Step 6: Format dates by location.** Prose uses the owner's country convention, which is "14 Apr" for most countries and "Apr 14" for the US. Metadata uses ISO form, such as "2026-04-14".

The opening lines of Cash & Finance combine several of these rules, with `{{CCY}}` standing for the currency code. They give the cash balance and its week-over-week (WoW) change, month-to-date (MTD) revenue against last month, and outstanding accounts receivable (AR) across open invoices:

```markdown
- **Cash balance**: {{CCY}} {{BALANCE}} ({{▲|▼|▬}} {{CCY}} {{DELTA}} WoW)
- **MTD revenue**: {{CCY}} {{MTD}} vs. {{CCY}} {{PRIOR_MTD}} last month ({{▲|▼|▬}} {{PCT}}%)
- **Outstanding AR**: {{CCY}} {{AR_TOTAL}} across {{N}} open invoices
```

A list of invoices more than 30 days overdue comes later in that part, each with customer, amount and days. The finished report should aim for one page and may not exceed two.